**Keeping PR Steward away from certain kinds of work**

To stop Claude Code's PR Steward agent from doing some things on your GitHub pull requests, switch off the matching toggle on claude.ai. All of them start on: **Failing CI and merge conflicts**, **Findings from Code Review and other review bots**, **Reviewer comments**, **Reply and resolve threads**, and **Include your draft PRs**. **Reply and resolve threads** requires **Reviewer comments** to be on. Be aware that instructions in a repository's `.claude/skills/steward/SKILL.md` may conflict with your choices. To reach the toggles, open **Settings > Code**, go to **PR Steward**, and answer **How much should Steward do on its own?** with **Customize**.